A spreadsheet is how Lena guesses what remains of her Claude Max plan's monthly API credit and when it lapses. She runs a newsletter summarizer on the Claude API and updates the sheet by hand from her subscription receipts.

The Claude Console already shows both figures. In the Console organization linked to her plan, the Billing page at `platform.claude.com/spending/billing` has a **Promotional credits** section. The credits included with Claude Max, Ultra, and Team plans are listed there with their amount and expiry date, so she can retire the spreadsheet.

One column of her sheet rested on a mistake. She had assumed that leftover credits would let her chat longer in Claude or work longer in Claude Code. The credits don't change the plan's usage limits in either product; those limits stay the same as before she claimed.